An admin console that lets someone change the status filter while viewing page three of Claude Enterprise increase requests should discard its saved cursor and reload from the first page. In the Spend Limits API, a cursor is tied to the `status[]`, `user_ids[]`, `period[]` and `actor_ids[]` values that produced it. Sending it with different values yields a 400 response stating "cursor does not match current query parameters".